**Q: Full tool list for the PowerPoint (By Anthropic) extension?**

The PowerPoint (By Anthropic) extension, which lets Claude control Microsoft PowerPoint on macOS through AppleScript automation, provides 11 tools. A tool here is a named action that Claude can use in PowerPoint. In the order shown on the Claude marketplace listing, they are:

- `create_presentation`
- `open_presentation`
- `add_slide`
- `get_slide_content`
- `set_slide_title`
- `add_text_to_slide`
- `insert_image`
- `delete_slide`
- `save_presentation`
- `close_presentation`
- `export_pdf`

Between them, the 11 cover the three areas that the listing names: presentation creation, slide management and content editing. The extension needs your explicit permission through macOS security prompts before it accesses PowerPoint.